The ad-manager skill, part of Anthropic's Small Business plugin in the anthropics/knowledge-work-plugins GitHub repository, includes a reference file named `data_sources.md`. The file covers three subjects: where ad performance numbers come from, how to get them when no connector is available, and how to reconcile the figures an ad platform reports with those in the owner's CRM (customer relationship management system).